`block.type` is the field to test before reading text from a Claude API response in the Anthropic TypeScript SDK. The response's `message.content` is a collection of content blocks, each labeled with a type, and `block.text` is read from those whose type is `"text"`.

```typescript
for (const block of message.content) {
  if (block.type === "text") {
    console.log(block.text);
  }
}
```

Here `message` is the awaited result of `client.messages.create()`.